# Code review: a browser toolset entry for the Messages API

A pull request adds Claude's browser use tool. This tool is a client toolset, meaning that one `tools` entry declares a fixed set of Anthropic-defined member tools which the application executes. The proposed entry:

```json
{
  "type": "browser_toolset_20260801",
  "strict": true,
  "defer_loading": true,
  "configs": {
    "javascript_exec": {
      "enabled": true,
      "cache_control": { "type": "ephemeral" }
    }
  }
}
```

**`strict: true`.** Toolset entries don't support it, and the API answers with `invalid_request_error`. The same error applies to `input_examples`, to a code execution caller in `allowed_callers` (the only accepted value is `["direct"]`, so programmatic tool calling is unavailable), and to a `tool_choice` of type `tool` that names the toolset or a member.

**`defer_loading` at the top level.** This flag, which holds a definition back until tool search loads it, is rejected on the entry. It belongs on each member in `configs`, with one value shared by all enabled members, because tool search loads the toolset as a single definition. Deferring them all also requires a non-deferred tool search tool in the request.

**`cache_control` inside a member.** A member's value takes `enabled` and `defer_loading` and nothing else; other fields and unknown member names are rejected. The prompt-cache breakpoint goes on the entry.

**Caching and deferral together.** Deferred definitions stay outside the cached prefix, so an entry with deferred members shouldn't carry `cache_control`. The breakpoint would move to a non-deferred tool.

The author chose caching and dropped deferral:

```json
{
  "type": "browser_toolset_20260801",
  "configs": {
    "javascript_exec": { "enabled": true }
  },
  "cache_control": { "type": "ephemeral" }
}
```

Members missing from `configs` keep their defaults.